**Images, tool settings and broken caches in Claude requests**

Going from a prompt without images to a prompt with images, or the reverse, breaks a cached prefix on the Claude API. Modifying tool use settings has the same result. Neither effect means the features are incompatible: a request can include images for vision, use tools, and still be cached. Prompt caching works together with tool use and vision, and the break comes from changing image presence or tool use settings across requests.